**The `rbac_group_order` parameter**

`rbac_group_order` is an optional array of strings in the body of Update Claude Code Managed Settings Configuration, a beta Claude API endpoint for Claude Enterprise organizations. It lists every RBAC Group that has Claude Code settings, each exactly once, with the highest precedence first. The parameter cannot be sent alone: it requires `rbac_group_order_version`, and that parameter in turn requires `rbac_group_order`. With one group holding settings, the body looks like this:

```json
{
  "rbac_group_order": ["rbac_group_012rppKaSVsmTo6NqRDXQXNF"],
  "rbac_group_order_version": "<version from the read>"
}
```